**Q: Once I've approved a tool for an agent, say email, can I stop it from using everything that tool can do?**

Yes. Anthropic's "Zero Trust for AI Agents" guide calls this capability restrictions, which limit what permitted tools can do. Its email example fits your case: the tool might be restricted to reading, with the ability to send requiring separate authorization. The guide also describes a database tool that might permit queries but prohibit schema changes.

In larger enterprise services such as Active Directory, the guide says these restrictions typically take the form of role-based access controls (RBAC) on the provisioned account. Capability restrictions belong to Phase 5 of the guide's agent implementation workflow, securing tool access.